The `auto` permission policy in Claude Managed Agents, written `permission_policy: { type: 'auto' }`, allows the server to deny a tool call on its own. Such a call shows `evaluated_permission === 'deny'` on its tool-use event, and `evaluation.evaluated_permission.reason_code` is `'high_risk'` or `'indeterminate'`. Nothing waits on the client: the agent receives an error tool result and the session keeps running. A TypeScript client can record the denial without answering it:

```ts
if (event.evaluated_permission === 'deny') {
  console.log(event.id, event.evaluation.evaluated_permission.reason_code)
}
```

A `user.tool_confirmation` sent for this call returns a 400.